An administrator at a firm with several European offices sees two puzzles in Claude Desktop on 3P. A cost label configured with the header name `X.Office` has no effect, and after she renames it, the gateway log shows `Z%C3%BCrich` where she expected a city name.

Both follow from the rules for usage tags (beta), labels that administrators define in `usageTags` and users fill in. The `header` field, available in Claude Desktop 19.28495.1 or later, names the request header that carries a tag's value to the model provider. It can be up to 64 letters, digits, hyphens, and underscores. Claude Desktop ignores a tag whose `header` has any other character, so the dot disabled the tag, while `X-Office` works.

In the value, Claude Desktop percent-encodes characters outside printable ASCII. `Zürich` therefore arrives as `Z%C3%BCrich`, and her reports need to decode it.